Once a Claude message batch has ended, its per-request outcomes are read in Java as a stream. Open the stream with try-with-resources, walk it with `results.stream().forEach(...)`, and take `response.customId()` from every item to learn which request it answers.

```java
try (StreamResponse<MessageBatchIndividualResponse> results =
        client.messages().batches().resultsStreaming(batch.id())) {
    results.stream().forEach(response -> System.out.println(response.customId()));
}
```

`StreamResponse` is imported from `com.anthropic.core.http`. The Anthropic Java SDK method that opens Message Batches API results is `resultsStreaming`.